**`Work.Get` and `Work.Update` in the Anthropic Go SDK**

`client.Beta.Environments.Work.Get` fetches one item of an environment's self-hosted work through GET /v1/environments/{environment_id}/work/{work_id}. `client.Beta.Environments.Work.Update` uses POST on the identical path. Both are beta methods in the Anthropic Go SDK and return `*anthropic.BetaSelfHostedWork` with an `error`. The path holds two IDs, but the string argument after the context is `workID` in both signatures.

```go
client.Beta.Environments.Work.Get(ctx context.Context, workID string, params anthropic.BetaEnvironmentWorkGetParams) (*anthropic.BetaSelfHostedWork, error)
client.Beta.Environments.Work.Update(ctx context.Context, workID string, params anthropic.BetaEnvironmentWorkUpdateParams) (*anthropic.BetaSelfHostedWork, error)
```